**Q: Our scripts hardcode `mcp-tunnel` and one deployment folder. Will they work for the second install when I change the certificate option on our Claude Enterprise MCP tunnel?**

Not as written. The second install, which uses the new certificate option, needs another install name, and you use that name in each step and command for that install. Scripts that hardcode `mcp-tunnel` need the new name substituted when they target the second install. Work in a new directory as well, so that the first install's files aren't overwritten. Keep track of both pairs of name and directory, because you later remove the first install using its own name and its own directory.